**Q: Is every tool in the Lifesight connector either a measurement report or a budget planner, or are there others?**

There are others. Apart from its measurement and planning tools, the Lifesight connector for Claude lists five more among its 22:

- `get_workspace_context`
- `switch_workspace`
- `check_figures`
- `get_cue_cards`
- `send_feedback`

Two of these names, `get_workspace_context` and `switch_workspace`, refer to the Lifesight workspace, which is what the connector links Claude to in Lifesight's marketing measurement platform. Access through the connector follows the workspace membership and permissions of your Lifesight account.